On her first week at a real estate agency's web team, Priya is asked to add ready-made video calling to the site for remote property tours. The project uses npm, and she needs to know what to install and what to put at the top of her file.

The web version of the Zoom Video SDK UI Toolkit, a set of pre-built video chat components, installs with one command:

```bash
npm install @zoom/videosdk-zoom-ui-toolkit --save
```

The Zoom plugin's reference, in Anthropic's knowledge-work-plugins repository, then shows two imports, one for the library and one for its stylesheet:

```javascript
import uitoolkit from "@zoom/videosdk-zoom-ui-toolkit";
import "@zoom/videosdk-ui-toolkit/dist/videosdk-zoom-ui-toolkit.css";
```

The two paths differ as the reference writes them: the library import uses `@zoom/videosdk-zoom-ui-toolkit`, while the stylesheet path begins with `@zoom/videosdk-ui-toolkit`. After the first import, Priya calls the toolkit through the `uitoolkit` object.